**Running a managed local MCP server on chosen systems only**

Limiting a managed local MCP server to particular operating systems became possible on third-party (3P) deployments with Claude Desktop v5.1231.0, dated 2026-11-10. The server's entry in `managedMcpServers` omits its own `command` and supplies one for each system under `platformOverrides`, using no names other than `linux`, `darwin` or `win32`. Devices still on an older version discard the entry, and if nothing else remains in the list they block the MCP tools of plugins, so every device needs the update beforehand.